Two groups are shut out of endpoints like `GET /v1/organizations/plugins/{plugin_id}/versions/{version}/content`: Claude Platform (Claude Console) organizations, and any organization with HIPAA readiness enabled. Access requires a Claude Enterprise organization that has not enabled HIPAA readiness. This availability rule covers Anthropic's Plugins API as a whole, including its archive download endpoint.